A board-game publisher checks draft rulebooks for contradictions with a saved assistant set to work at a high level of effort. For one rulebook, an editor swaps in a different model for that run only and assumes that the high setting comes along.

It does not. In Claude Managed Agents (beta, header `managed-agents-2026-04-01`), a session can override the agent's `model` without changing the agent, but the override replaces the entire `model` object. Suppose the agent stores:

```json
{"id": "claude-opus-5-6", "effort": "high"}
```

An override naming only `claude-opus-5-5` leaves the agent's `effort` behind. To run the session at a specific level, state it inside the override's own `model` object:

```json
{"id": "claude-opus-5-5", "effort": "high"}
```

The `effort` field accepts a level string (`low`, `medium`, `high`, `xhigh` or `max`) or an object such as `{"type": "high"}`. The stored agent keeps its original model and effort.